Skipping a version is the plan at a mining-equipment distributor, whose tender-writing tool runs on Claude Opus 5 with thinking turned off and will move straight to Claude Opus 5.6. The developer wonders whether the newest prompting guide describes the whole jump.

It describes one step. "Prompting Claude Opus 5.6" covers differences from Claude Opus 5.5: effort, research and long agent tasks, progress updates, the detail and length of written work, and safeguard refusals. The earlier step is in "Prompting Claude Opus 5.5", which covers differences from Claude Opus 5: effort calibration, prompts written for thinking disabled, user-facing progress updates, safeguard refusals, and tools for complex visual inputs.

The developer starts with the Opus 5.6 guide, since that is the target model, and checks its topic on the detail and length of written work. The Opus 5.5 guide holds the topic on prompts written for thinking disabled.